An engineer at a regional bus operator plans to save time after a break-in by reinstalling the software that connects Claude to the timetable server right on top of the old install, leaving the existing keys in place.

For a compromised MCP tunnel in Claude Enterprise, the stored credentials must be deleted first, so that a new install doesn't use the old certificate authority (CA) again. The replacement tunnel needs new tokens and a new CA.

Each deletion targets one install precisely, using that install's own cluster context, name and directory. If the operator gave an install a name other than `mcp-tunnel`, that name replaces `mcp-tunnel` in the commands. Backups of these credentials are deleted as well, once no install uses the CA. Any copy that was set aside as evidence for the security team is kept.